Nobody at a board-game rules helper has ever needed to trace an answer back to its conversation, so the developer wants her agent server to stop tracking replies. She was about to schedule a nightly purge query.

Self-hosted Claude Managed Agents keeps a record of each model reply, by default for 45 days, and has a setting that ends this. With `store.model_request_retention_days` set to `0`, the server stops the records and permanently deletes them from the database, usually within 2 hours of the last restart.

The order is strict, because an earlier release fails to start with the setting:

1. Upgrade every server to the latest release.
2. Set `store.model_request_retention_days` to `0`.
3. Restart the servers.

Backups keep their copies of the records. Without the records, the server can't find the session behind a reply.